**Two copies of one diagram, two different Claude API bills**

Send the same diagram to the Claude API at a small size and again at a much larger size, and the larger copy consumes more input tokens although it shows nothing new. PDFs behave the same way. The cause is how vision inputs are tokenized: by pixel area, with each patch of 28×28 pixels counting as about one token. Cost therefore scales with resolution and not with information content. Since that ratio describes the current formula, check it against the Vision documentation.